**Q: I'm guessing that my noisy veloVI streamlines come from including too many genes. Am I on the right track? Training also ran out of memory once.**

You are. The troubleshooting table in the veloVI reference of the scvi-tools skill (Anthropic's bio-research plugin) attributes noisy streamlines to too many genes, and its fix is to reduce `n_top_genes`. It attributes memory errors to a large dataset, with the fix of reducing `batch_size`. The reference sets these two parameters in preprocessing and in training, where `vae` is the veloVI model:

```python
scv.pp.filter_and_normalize(
    adata,
    min_shared_counts=20,
    n_top_genes=2000
)

vae.train(
    max_epochs=500,
    early_stopping=True,
    batch_size=256
)
```

If you started from these values, go below 2000 genes for the noise and below a batch size of 256 for the memory error. The table names no specific lower values.